**`CLAUDE_CODE_ALT_SCREEN_FULL_REPAINT`**

`CLAUDE_CODE_ALT_SCREEN_FULL_REPAINT` affects Claude Code's fullscreen rendering. With the value `1`, Claude Code repaints the entire screen on every frame instead of sending incremental updates. Use it when fullscreen mode shows stale or misplaced text fragments. Claude Code turns this on automatically for background sessions and agent view on Windows.

```bash
export CLAUDE_CODE_ALT_SCREEN_FULL_REPAINT="1"
claude
```